**Setup code in the Claude Cookbook customer service agent recipe**

`anthropic.Client()` creates the Claude API client in the Python setup of the Claude Cookbook recipe "Creating a customer service agent with client-side tools" (published April 3, 2024). The `anthropic` package is installed first with `%pip install anthropic`. After the import and the client, a constant named `MODEL_NAME` holds the model ID `claude-opus-5-5`, which the recipe's later API calls use.

```python
%pip install anthropic

import anthropic

client = anthropic.Client()
MODEL_NAME = "claude-opus-5-5"
```